Claude Mythos Preview and Claude 4.6 and later models, with Claude Haiku 5.5 as the exception, charge standard prices across the full 1M token context window. No long-context surcharge applies, so a 900k-token request and a 9k-token request are billed at the same per-token rate. Prompt caching and batch processing discounts also hold at their standard rates across the whole window on these models.